Group `rlg_01Wn3pBz6kCg9vHtQ7mLxD5a` is the batch group in Anthropic's example response from the Claude Rate Limits API organization endpoint, `/v1/organizations/rate_limits`. Its `group` object has only `type` and `id`, with no `display_name`. The entry's `models` field is `null`, and its single limiter is `enqueued_batch_requests`, shown with the sample value 500000.

```json
{
  "id": "rlt_01EyY8kq14eviKJPgepbgBH4",
  "type": "rate_limit",
  "group": { "type": "batch", "id": "rlg_01Wn3pBz6kCg9vHtQ7mLxD5a" },
  "models": null,
  "limits": [{ "type": "enqueued_batch_requests", "value": 500000 }]
}
```